**Decision Guide: Matching a Docket Question to the Bloomberg Law Plugin**

The Bloomberg Law plugin for Claude works with court dockets, the records that courts keep of cases and their filings. This guide pairs common questions with the capability or tool name on the plugin's Claude marketplace listing that fits each one.

**If the matter has not been located yet,** begin with search. The plugin can search by case, party, court, judge, filing, or keyword, and the tool named for this job is `BLAW__docket_search`.

**If a set of results needs a visual form,** the second search tool is `BLAW__docket_visualize_search_results`.

**If the matter is already known,** move to retrieval. The listing says users can retrieve docket details and filing information.

**If the matter must be followed over time,** use monitoring. Alerts and tracks are the two monitoring mechanisms that the listing names.

**If the question concerns cost,** there are two tools to choose between. One is named for dockets, `BLAW__docket_get_docket_cost`, and the other for pleadings, `BLAW__docket_get_pleading_cost`.

**If the question concerns how a case may turn out,** the single tool named for that purpose is `BLAW__docket_get_outcome_prediction`. More broadly, the listing counts surfacing litigation insights among the plugin's capabilities.

These pairings rest on the tool names, because the listing presents the names without individual descriptions or parameters.